**Q: After a 409 on updating a Claude Tag domain entry, which rules are in force: the old ones, or the ones I sent?**

The old ones. When the Claude Tag API (beta, Claude Enterprise organizations only) refuses an update with `domain_already_exists`, the entry that you tried to change goes on allowing or blocking exactly what it did before the request.

The refusal happened because another entry in the Bundle already has the `match` and `action` that you sent; its ID is in `error.details.domain_id`. Decide whether that existing entry replaces the one that you were editing. If it does, delete the entry that you tried to update, because its earlier rule remains active until you remove it.